In the config of a wine-shop newsletter tool, a comment reads "bulk tasting notes, 1.50 in, 7.50 out" with no model named. The new maintainer needs to work out what the comment describes and what can still be used.

Those numbers match a rate in the Message Batches API, which processes Messages requests asynchronously at half of standard prices: $1.50 / MTok for input and $7.50 / MTok for output, with MTok standing for million tokens. Three models are listed at that rate:

- Claude Sonnet 4.6
- Claude Sonnet 4.5, retired except on Amazon Bedrock (bedrock-runtime)
- Claude Sonnet 4, retired except on Claude Models on Google Cloud (Google managed)

Only Claude Sonnet 4.6 carries no retired label, and its ID `claude-sonnet-4-6` is among the models supported for batches. The price alone cannot identify the model, so the maintainer should check the `model` value in the requests.